# Design note: a Claude Code launcher that enters a sandbox

**Context.** Claude Code starts its background service and agent view sessions through the script named in `CLAUDE_CODE_PROCESS_WRAPPER` (v2.1.208 or later; ignored on Windows). The script does its setup and then replaces itself with Claude Code through `exec "$@"`. This note covers a launcher whose setup enters a namespace or sandbox.

**Environment.** The launcher is free to add variables, injected credentials for instance, but every inherited variable has to reach `exec`. An allow list is therefore ruled out. The per-session authentication tokens, the model and provider selection, and `CLAUDE_CODE_PROCESS_WRAPPER` itself all ride on the inherited environment. Rebuilding that environment from an allow list breaks the sessions, and `/status` reports a launcher mismatch. Where the sandbox resets the environment, the launcher re-exports the inherited one verbatim inside the sandbox.

**Working directory.** Claude Code treats the directory it starts in as the place to work, so a changed directory can put a session in the wrong project. Where the sandbox resets the working directory, the launcher returns to its starting directory from inside the sandbox before calling `exec`.

**Re-entry.** Every nested self-spawn goes through the launcher again, so the script will be invoked from inside itself. If entering the sandbox means acquiring an exclusive resource, the script needs a way to detect that it already holds that resource.

**Time.** Each run must get to `exec` in roughly three seconds, because one background session can run the launcher three times in series before producing output. Slow steps such as a single sign-on exchange happen lazily or come from a cache, and each step that waits on the network carries its own time limit.